**Q: We use Workforce Identity for Vertex AI. I figured Claude Desktop on 3P only had the Google OAuth client settings. Is there anything for our setup?**

There is. Besides the `inferenceVertexOAuth*` keys, Claude Desktop on 3P (third-party) has four Workforce Identity keys for Vertex AI:

- `inferenceVertexWorkforceAudience` (Workforce Identity audience)
- `inferenceVertexWorkforceUserProject` (Workforce Identity billing project)
- `inferenceVertexWorkforceAuthFlow` (Workforce Identity sign-in flow)
- `inferenceVertexWorkforceOidc` (Workforce Identity IdP (OIDC)), where IdP means identity provider and OIDC means OpenID Connect

The billing project is the hardest to guess, because its key name ends in `UserProject` and never mentions billing. These are Connection keys, and all four also work with an Admin Console deployment.